An assistant who files finished work for a research team needs to know which files to expect at the end of a new-stock project and how they will be named.

Task 5 (Report Assembly) of the initiating-coverage skill, in the equity-research plugin of Anthropic's anthropics/financial-services repository, names two deliverables. The primary one is the Word report, shown here with the sample filename from the Task 5 reference:

```
[Company]_Initiation_Report_[Date].docx
Tesla_Initiation_Report_2024-10-27.docx
```

The supporting deliverable is the Excel financial model, which comes from Task 2:

```
[Company]_Financial_Model_[Date].xlsx
```

The bracketed parts are filled with the company name and the date. Both files are to be packaged together for final delivery, so the assistant should receive the report and the model as a pair.